**I'm putting together a budget for a Claude Fable 5.2 project. What are the token rates, and is there a cheaper way to run bulk jobs?**

Base pricing for Claude Fable 5.2 is $8 per million input tokens and $40 per million output tokens (written $8 / MTok and $40 / MTok). An output token therefore costs five times as much as an input token.

For bulk jobs, the Batch API takes 50% off, and the discount covers input and output alike. That works out to $4 per million input tokens and $20 per million output tokens. As a worked example, a job with 10 million input tokens and 1 million output tokens costs $120 at base rates ($80 plus $40), or $60 through the Batch API.